# Three long-running mcpdo commands compared

Some commands in `mcpdo`, the experimental MCP Inspector client that keeps named connections open in a background daemon, can run for a long time. They differ in how they end.

| Command | Ends when | Final output |
| - | - | - |
| `tools/call --task` | The task finishes | The final result |
| `tools/call --load` | The run completes, or Ctrl+C | A summary, or none after Ctrl+C |
| `events/stream` | Ctrl+C, or the server ends it | A `terminated` line if the server ended it |

**Task calls.** `mcpdo @my-server tools/call --task start_job size:=large` is how a legacy connection calls a tool that requires task support; without the flag the call is refused. Modern servers decide per request whether to return a task, so there `--task` has no effect on the wire. The command waits for completion before printing, and if the task reaches `input_required`, its question goes through the ordinary elicitation handling.

**Load runs.** This command keeps 20 calls in flight for 30 seconds:

```bash
mcpdo @my-server tools/call search query:=mcp --load --load-concurrency 20 --load-duration 30
```

It is the load mode of the one-shot CLI (`mcp-inspector --cli`), with identical flags, defaults, thresholds and summary fields. The daemon performs the run, so later commands on that connection wait. Ctrl+C cancels the calls in flight and prints no summary.

**Event streams.** On a modern connection whose server advertises the Events extension, `mcpdo @my-server events/stream incident.created` subscribes by push and emits one line per `subscribed`, `active`, `event`, `gap`, `error` or `reconnect` message. When the server closes the subscription, the command prints `terminated` with the reason and exits. Passing `--cursor` picks the stream up from a given position.